**Q: Which clauses does `ip-clause-review` cover?**

Step 3 of the `ip-clause-review` skill, in Anthropic's claude-for-legal `ip-legal` plugin, is a clause-by-clause review that has Claude look for eleven types of IP clause:

1. Assignment / work-for-hire
2. Ownership of deliverables
3. Improvements and derivatives
4. Background IP vs. foreground IP (pre-existing versus newly created IP)
5. License grants
6. IP warranties
7. IP indemnities
8. Moral rights waiver
9. Open source representations
10. Trademark use
11. Confidentiality / trade secrets

Ownership of deliverables is listed separately because the skill treats it as distinct from assignment. For each clause that is present in the agreement, Claude produces its own block in the review memo.